**Is the auto-resume helper mandatory? We'd like control over each request, and our HTTP client caps total request time.**

It's optional. Resumable Messages (Claude API beta, header `resumption-2026-10-08`) can be driven in two ways. The SDK can resume for you, for example with `BetaAutoResumeMiddleware` in Python. Or you do it by hand: send `"resumption": {"type": "enabled"}` on the first request, then return the token of each paused response until the turn ends. Your time cap matters in both approaches. If the client limits the duration of a whole request, set that limit to the server timeout or higher, so that the client waits for the response. The server timeout is one of the points where the API can pause a turn and return a token.